**Q: After we enabled `OTEL_LOG_TOOL_DETAILS`, our chart of Claude Code tool failures grouped by `error` exploded into hundreds of values. What should we group on?**

Switch to `error_class`. On the `claude_code.tool.execution` span in Claude Code's OpenTelemetry traces (beta), `success` is `true` or `false`. When execution fails, `error` normally holds a category such as `Error:ENOENT` or `ShellError`, but with `OTEL_LOG_TOOL_DETAILS` set it holds the full error message instead. That explains your chart.

The `error_class` attribute, in Claude Code v2.1.268 or later, keeps the category even when `error` has the full message. It uses identifier form: any character other than a letter, digit or underscore becomes `_`. So `Error:ENOENT` appears as `Error_ENOENT`, and `ShellError` stays `ShellError`.